**Can a customer's accountant treat our app's spend cap figure as the amount they'll be billed?**

They shouldn't, for two reasons. First, a Linked billing spend cap (Claude Platform, beta) counts token costs and web search fees at list prices, before any negotiated discount. The bill can differ from that count, and a customer with a discount can reach the cap before their bill gets there.

Second, the total can end above the cap. The request that crosses the cap is still served, and requests already running are allowed to finish. How far the total goes over depends on concurrency: the more requests run at once, the larger the excess can be.